A dropdown in a language school's admin page lets staff pick which model Claude uses in a new Slack channel. The list was hard-coded, and one choice now produces an error.

The page sends a setup request to the Claude Tag API, a beta for Claude Enterprise organizations only. A model that the organization isn't offered can produce this `400` response:

```json
{
  "type": "error",
  "error": {
    "type": "invalid_request_error",
    "message": "settings.model: must be a model the organization is offered",
    "details": {
      "error_code": "slack_channel_set_up_settings_refused",
      "slack_channel_id": "slch_011CZkZmRt4vNq8sHbYw2KdX"
    }
  },
  "request_id": "req_018EeWyXxfu5pfWkrYcMdjWG"
}
```

The code shows that the channel was set up but its settings were refused, so nothing is stored on it, and `slack_channel_id` identifies that channel. The admin page asks for a model that the organization is offered, then changes the channel's settings or repeats the setup request.